On-demand file access is a property of Agent Skills on Claude Platform: Claude reads just the files that a given task requires. A Skill is a directory, and it may hold dozens of reference files. When a task calls only for the sales schema, Claude loads that single file. Everything else remains on the filesystem and costs zero tokens.